**Four ways an MCP server ends up blocked in Claude Code**

An MCP server can be refused in Claude Code because it is explicitly denied, which comes from a matching `deniedMcpServers` entry. It can be left off an allowlist, meaning it matches nothing in `allowedMcpServers`. A server configured in `~/.claude.json` or `.mcp.json` is blocked when `strictPluginOnlyCustomization` has `mcp` locked. A claude.ai connector is blocked by `disableClaudeAiConnectors`. Whichever applies, reconnecting or re-enabling the server in `/mcp` shows `MCP server <name> is blocked by enterprise managed policy`.